A trivia-night question writer serves some venues with Claude Sonnet 5.5 and others with Claude Haiku 5.5. It compacts long sessions through the Claude API (beta), keeps recent turns, and wants mismatched reasoning discarded quietly. Its requests don't use adaptive thinking.

The control for this is `block_binding`, which holds `prefix_mismatch_behavior` and needs the `thinking-binding-controls-2026-08-01` beta header. On these two models it works only with `thinking: {"type": "adaptive"}`:

```json
{"type": "adaptive", "block_binding": {"prefix_mismatch_behavior": "drop_block"}}
```

Staying on another thinking setting leaves two routes. The developer can remove the `thinking` and `redacted_thinking` blocks from the kept turns. Or he can meet every condition for kept thinking: each compaction runs on a model with preserved thinking, kept turns directly follow the summarized messages unchanged, and `system` and `tools` don't change, except for unreferenced `defer_loading: true` tools.